If a regulator asks why something was not deleted, the answer "we had a legal obligation" has to come with a citation, which is why each claimed exemption must be documented. The usual issues to work through are other people's data needing redaction, a specific retention obligation that blocks deletion, an active litigation hold on the person's data, and backup rotation or technical-feasibility accommodations, which should be recorded and never serve as a general excuse. This checklist appears in Step 4 of `dsar-response`, the Data Subject Access Request skill in Anthropic's privacy-legal plugin.